**We're launching a collection of 35 shirts. I assume Print on Demand Listings for Etsy can write text for all of them in one go, probably with one shared set of tags?**

Both assumptions are off. The Claude plugin has a skill for groups of products, `write-many-pod-listings`, but it handles up to 20 Printify products at once, so 35 shirts are over the limit for a single group. The text isn't shared across the group either: every product gets its own Etsy title and its own tags. A launch like yours does fit the skill's purpose, which is to serve sellers who have many print on demand products or a new collection.